**My handler for the Claude OAuth token endpoint parses every failure as JSON and reads `error`. It crashed last night. Aren't all OAuth errors supposed to be JSON?**

Not all of them are. The token and pushed authorization request (PAR) endpoints of Claude Platform OAuth (beta) normally return JSON with `error` and `error_description`, but some responses use a different format that might not be JSON. You can get one when:

- `auth.claude.com` rate-limits your request.
- `auth.claude.com` has an outage.
- You send a `grant_type` it doesn't know.
- One of your parameters is too long.

Make the parser tolerate a non-JSON body, then test whether `error` is present and is a string. When it isn't, decide what to do from the HTTP status code.